A result of `{text: null, reason: "binary_not_extracted"}` means the requested FHIR document was a binary type, for example a PDF, a DOCX file, an image, or a CDA wrapping a base64 body. Plain text, markdown, HTML/XHTML, RTF/richtext and XML/C-CDA narrative sections are instead decoded inside the server process and returned as `{id, content_type, text, untrusted: true}`. Both responses come from `get_document_content` in the anthropics/healthcare server mcp-server-fhir, which reaches the content by following `attachment.url` to `Binary/{id}` on the same origin only.